A procurement manager at a logistics firm gets a request: the engineers want an AI coding tool in their terminals. The firm already reaches Claude through Amazon Bedrock under a commercial agreement, and the manager wonders whether that agreement also covers the new tool.

The tool is Claude Code, and the existing commercial agreement applies to its usage. This is true when a customer uses the Claude API directly, called first-party (1P) access, and also when it goes through Amazon Bedrock or Google Cloud's Agent Platform, called third-party (3P) access. The one exception is where the customer and Anthropic have mutually agreed otherwise, so the manager should check whether any such arrangement exists.

The platform used for access does not change the underlying rules either. Wherever Claude Code is reached from, Anthropic's standard terms continue to govern it.